`enabled: false` is what the Anthropic TypeScript SDK sends to the API for each member that a driver for the beta browser toolset (`browser_toolset_20260801`) leaves un-overridden, so a driver needs to override only the members its backend supports. The same value is sent for a member written as an arrow-function field: such code compiles, but the SDK does not detect it. Members must be methods, like this one.

```ts
protected override async screenshot(ctx: BetaToolsetCallContext, input: Beta.BetaBrowserScreenshotInput) {
  return { data: await this.backend.pngBase64(input.tab_id) };
}
```